Anthropic engineers wondering whether to hold a merge, or asking "what's wrong with CI?", can read a single company-wide channel instead of messaging the CI team. The reports there are written newsroom-style and draw on four inputs: the Slack channel for each incident, build metrics, merge queue stats and deploy lag. Sachin Malhotra explained in an August 2026 article that his team built an agent for this purpose so that several incidents could be seen together, and named it ci-weather.